**A conversation on day one with MCP tunnels**

*Two engineers discuss MCP tunnels, the Claude Platform research preview that lets Claude call private Model Context Protocol (MCP) servers.*

**New engineer:** Production runs on Kubernetes. Should I install there first?

**Mentor:** Not yet. Since you haven't used tunnels before, run the quickstart and get one working locally. It uses Docker Compose and a sample MCP server. Production configuration comes after that.

**New engineer:** What do I decide for production?

**Mentor:** Two things. One is the target: Anthropic's Helm chart on Kubernetes, or Docker Compose on a single host or for local testing. The other is how setup authenticates. With an OIDC identity provider, such as a Kubernetes cluster, cloud IAM or SPIFFE, use programmatic access through Workload Identity Federation. Without one, or while testing, use manual credentials.

**New engineer:** When is the tunnel usable?

**Mentor:** When it's active, which takes an active CA certificate and a connected tunnel stack, meaning cloudflared and the proxy running in our network. From then on Claude Managed Agents and the Messages API can reach the servers behind it.

**New engineer:** Will colleagues see it in claude.ai?

**Mentor:** No. A tunnel created through the Claude Console isn't available as a claude.ai connector.

**New engineer:** So where does it appear?

**Mentor:** In the Console, when you create a Managed Agents session with **Create new agent** selected. Open the **MCP server** dropdown, and tunnels sit at the top, above the public connector catalog. The list shows tunnels in that session's workspace that have at least one active certificate, so check the workspace and the certificate if ours is missing.